**Briefing: list rules for the web tools in `anthropic_beta_agent`**

The `anthropic_beta_agent` resource in the public-beta Anthropic Terraform provider defines a Managed Agents agent. Its web tool settings, found under `tools.agent_toolset_20260401.configs`, include several lists with rules that are easy to confuse.

**Empty lists are rejected, and the remedy differs.** The list `web_fetch.url_sources.server_tool_results.except.tools` names the tools whose results do not contribute fetchable URLs; to exclude nothing, use `all`. Its counterpart `only.tools` names the tools whose results do contribute; to allow nothing, use `none`. For the search filters `web_search.allowed_domains` and `web_search.blocked_domains`, omit the field.

**The size limits are different.** The `except.tools` and `only.tools` lists hold between 1 and 128 entries, each with a different name. A domain list holds at most 64 entries.

**The entries have different shapes.** A tool entry requires a `name` string that is compared exactly, which means upper and lower case letters are different and "Web_Fetch" is not "web_fetch". A domain entry is a plain hostname such as "docs.example.com", written without a scheme or port; an optional path suffix is accepted.

**One URL source has no list at all.** `web_fetch.url_sources.user_input`, which determines whether URLs in the text of user messages may be fetched, offers just `all` (the default) and `none`.

A valid `except` list inside `url_sources` looks like this:

```terraform
server_tool_results = {
  except = { tools = [{ name = "web_fetch" }] }
}
```